# How to shape tool permissions in Claude Code 2.1

These steps use permission features that Claude Code, Anthropic's terminal coding tool, added in versions 2.1.0 and 2.1.3.

**1. Match shell commands with wildcards.** From 2.1.0, a permission rule for the Bash tool can hold `*` at any position. These three rules put the wildcard at the end, the start and the middle:

```
Bash(npm *)
Bash(* install)
Bash(git * main)
```

**2. Turn off a specific agent.** Version 2.1.0 added the `Task(AgentName)` syntax for disabling one agent. It works in the permissions of `settings.json` or through the `--disallowedTools` CLI flag.

**3. Narrow the built-in tools.** The `--tools` flag gained support in interactive mode in 2.1.0. Use it to restrict which built-in tools Claude can call during an interactive session.

**4. Choose where an approval is stored.** In the VS Code extension, 2.1.3 added a clickable destination selector to permission requests. It offers four places to save the setting: this project, all projects, shared with team, or session only.

**5. Check for unreachable rules.** Claude Code 2.1.3 began to detect unreachable permission rules. It warns after rules are saved and in `/doctor`, and the warnings give the source of each rule along with actionable guidance for fixing it.

**6. Account for the longer hook timeout.** Anyone who runs tool hooks alongside these rules should note that 2.1.3 raised the tool hook execution timeout from 60 seconds to 10 minutes.